**Pause points in Resumable Messages**

Under Resumable Messages (a Claude API beta), three kinds of stop can become a pause and not an ending:

- The response reaches `max_tokens`.
- The response reaches the server timeout.
- The response stops with `pause_turn`.

At any of these, the API can pause the turn and return a resumption token, which the client sends in a later request so that Claude continues. A token is possible, not certain: a short response might not get one.